**Q: Right now my MCP server sends `403` for any auth problem at all. A self-hosted Claude Managed Agents deployment is about to start calling it. Does the status code matter?**

It matters, so split the cases. A request with no token, or with an invalid one, gets `401`. A request whose token lacks the needed scope gets `403`.

To tell these apart, verify or introspect the access token before acting on the request, and check four things: issuer, expiry, scope, and audience. These statuses belong to the stage before a tool runs. Once a tool has started, report any failure as a tool error instead, because the deployment can otherwise send the request again and run the tool twice.